A customer who remembers a much lower past price may have been paying for fewer units. In one invented case, the new headline number for five units is more than double what the customer recalls paying for two, so Claude's review advises the owner to explain the difference in the cover note. Such a note originates in the call transcript rather than the pricing, wins jobs, and would not be surfaced by any template, according to the output template of the proposal-builder skill in Anthropic's Small Business plugin.